Every Claude request from a car-rental support bot should carry a header naming the branch office, and the same few lines have been pasted next to each call. Middleware in the Anthropic PHP SDK replaces the copies, because it runs your code around every HTTP request the client sends.

A middleware can take two forms. One is a callable that receives the request and `$next`, which continues the chain. The other is an instance of a class implementing `Anthropic\Middleware`, whose `handle()` method has the same signature. The `middleware` request option accepts either, so a closure is enough here:

```php
use Psr\Http\Message\RequestInterface;
use Psr\Http\Message\ResponseInterface;

$branch = function (RequestInterface $request, \Closure $next): ResponseInterface {
    return $next($request->withHeader('x-branch', 'airport'));
};

$client = new Client(requestOptions: ['middleware' => [$branch]]);
```